**Contact support** is the route to Enterprise Frontier Safeguards (EFS, in beta) for two approved outcomes in Anthropic's Verification Portal. **You're approved** with **Set up organizations** means the EFS terms aren't open to the company. **Setup isn't open for this organization yet** means the company is approved but this organization can't accept the terms. The third approved outcome, **Approved** with **Finish setup**, lets the company go straight on to setup.